**Q: Just checking before I add it: the Wix connector for Claude isn't only documentation lookup, is it? I believe some of its tools deal with the sites themselves.**

You're right. Among the 12 tools on its Claude marketplace listing, the Wix connector includes three site tools: ListWixSites, ManageWixSite and CallWixSiteAPI. Their names point to listing Wix sites, managing a Wix site and calling a Wix site API. They appear next to the documentation tools, such as SearchWixRESTDocumentation and ReadFullDocsArticle, and next to WixREADME and SupportAndFeedback. The listing's tagline also covers management, promising that you can create a website or online store, get a domain, and "manage it all on Wix".